Marcus, a desktop support technician, gets a ticket: a data engineer's Code conversations in Claude Desktop on 3P keep disappearing, although the company never configured any retention for them. Marcus checks and confirms that `codeSessionRetentionDays`, the app's "Code retention period" key, is unset.

The place to look next is Claude Code's own `cleanupPeriodDays` setting. It can delete conversations sooner than `codeSessionRetentionDays` would, and it can do so even when `codeSessionRetentionDays` is not set at all. Two locations matter. One is Claude Code's managed settings, where a `cleanupPeriodDays` value can cause the earlier deletion. The other is the user's own settings, where a value under 2 can do it. Marcus should inspect both, and an administrator choosing a long Code retention period should check `cleanupPeriodDays` too, since it can cut that period short.